**Q: Claude Models on Google Cloud (Anthropic managed): project has two workspaces. Which one owns a file I upload?**

The file belongs to the workspace whose ID is set for the upload request. Every workspace in Claude Models on Google Cloud (Anthropic managed) has its own workspace ID, and that ID decides ownership. The same rule covers skills, batches, Claude Managed Agents sessions, and other workspace resources. One way to set the ID for the SDK client or the `ant` CLI is an environment variable:

```bash
export ANTHROPIC_GOOGLE_CLOUD_WORKSPACE_ID="wrkspc_01AbCdEf23GhIj"
```

With that value in effect, the files, skills, batches, and sessions you create belong to workspace `wrkspc_01AbCdEf23GhIj`. Check the ID before you create anything so that it lands in the intended workspace.